An application can recognize a request for desktop action from the shape of the Claude API response. First, `stop_reason` equals `tool_use`. Second, `content` includes at least one `tool_use` block whose `name` is a specific action, called a member tool, for instance `left_click`, `type` or `screenshot`. With the computer use toolset `computer_toolset_20260801`, every one of those member blocks is also labeled `"toolset_name": "computer"`.